`schedule.cron.upcoming_runs_at`, the read-only list of upcoming cron occurrences on an `anthropic_beta_deployment` in the Anthropic Terraform provider, does not give exact start times. Each fire of the schedule is offset by a small per-schedule jitter. A run of the deployed agent therefore actually starts at its listed time or shortly after it.